**Get Skill (Claude API)**

Get Skill is the Claude API endpoint that retrieves one skill by its ID. The request uses the HTTP GET method, and the skill's identifier replaces `{skill_id}` in the path:

```
GET /v1/skills/{skill_id}
```

The endpoint returns a Skill object describing that single skill. Because the ID is part of the URL path, each call to Get Skill targets exactly one skill.